**Fresh plugins on a frozen Claude Code install**

A platform engineer named Lucía has switched off automatic updates for Claude Code on her team's workstations, because she rolls out new versions herself each month. The team's internal plugins change weekly, though, and she is tired of reminding people to refresh them by hand.

The environment variable `FORCE_AUTOUPDATE_PLUGINS` separates the two concerns. Claude Code 2.1.2, released on January 9, 2026, added it to allow plugin autoupdate even when the main auto-updater is disabled. The main auto-updater is the mechanism that updates Claude Code itself, while plugin autoupdate refreshes installed plugins.

Lucía leaves the main auto-updater disabled and sets `FORCE_AUTOUPDATE_PLUGINS` in the environment on each workstation. Since she controls which version is installed, she has to make sure that the version she rolled out is 2.1.2 or later, where the variable was introduced.